# Extension Negotiation in MCP Protocol Version 2026-07-28 and Later

A Model Context Protocol (MCP) extension is an optional addition to the specification that defines capabilities beyond the core protocol. Clients and servers announce the extensions they support through a field named `extensions` inside their capability declarations. Each key in that field is an extension identifier such as `io.modelcontextprotocol/ui`, and each value is that extension's settings object.

From protocol version `2026-07-28` onward, the client's declaration travels with every request, under `_meta["io.modelcontextprotocol/clientCapabilities"]` in the request's `params`:

```json
{
  "jsonrpc": "2.0",
  "id": 1,
  "method": "tools/call",
  "params": {
    "name": "get_weather",
    "arguments": { "location": "New York" },
    "_meta": {
      "io.modelcontextprotocol/protocolVersion": "2026-07-28",
      "io.modelcontextprotocol/clientCapabilities": {
        "extensions": {
          "io.modelcontextprotocol/ui": {
            "mimeTypes": ["text/html;profile=mcp-app"]
          }
        }
      },
      "io.modelcontextprotocol/clientInfo": {
        "name": "ExampleClient",
        "version": "1.0.0"
      }
    }
  }
}
```

The server's declaration appears in its response to `server/discover`, at `result.capabilities.extensions`:

```json
{
  "jsonrpc": "2.0",
  "id": 1,
  "result": {
    "resultType": "complete",
    "supportedVersions": ["2026-07-28"],
    "capabilities": {
      "tools": {},
      "extensions": { "io.modelcontextprotocol/ui": {} }
    },
    "_meta": {
      "io.modelcontextprotocol/serverInfo": {
        "name": "ExampleServer",
        "version": "1.0.0"
      }
    },
    "ttlMs": 3600000,
    "cacheScope": "public"
  }
}
```

Both messages name the same extension, but the values differ. The client supplies a `mimeTypes` list, while the server supplies `{}`. The schema of a settings object is specified by the extension it belongs to, and an empty object means that there are no settings. The server's `{}` therefore still advertises support for `io.modelcontextprotocol/ui`, because the identifier is present as a key.

These two locations apply to `2026-07-28` and later. Protocol version `2025-11-25` and earlier versions carry extension support in the `initialize` handshake instead.